"Keep the last ten messages" is the trimming rule in a crossword-construction helper, and its developer plans to apply it once a summary comes back from the Claude API.

A fixed count is the wrong cut for on-demand compaction (beta `compact-2026-09-04`), in which a request carrying `"compaction": {"type": "summarize"}` returns one signed `compaction` block. What leaves the front of the history must be exactly the messages sent to that compaction request, and nothing else from them may be kept. Everything appended since then stays, thinking included, and that thinking keeps verifying.

In Python, the helper records the count when it sends the request:

```python
sent = len(compaction_request_messages)
# later, when the block arrives
history = [{"role": "assistant", "content": [compaction_block]}] + history[sent:]
```

The beta header goes on the compaction request and on every request that carries the block.